A chemistry lab-notebook assistant calls a unit-conversion tool, and once in a while the follow-up request breaks. Its history code keeps reasoning with the test `block["type"] == "thinking"`.

That test misses a second block type. When part of Claude's reasoning is redacted for safety, the Claude API can return a `redacted_thinking` block, which has encrypted data and no text. It goes back to the API like any thinking block. A filter for type `thinking` alone drops it with no warning, and the turn breaks.

A redacted block is also different from the empty `thinking` block that `display: "omitted"` produces, so handling that case does not cover this one. The fix is to stop filtering the history:

```python
# content: the response's full content list
messages.append({"role": "assistant", "content": content})
```